By seven each morning a job board must sort the night's new postings by industry and seniority so that its email digest can go out. The script sends one posting to the Claude API, waits for the answer, then sends the next. Nobody watches individual replies; only the finish time matters.

Two changes fit. The postings are independent tasks, so the script can run their requests concurrently. Where the task allows, it can also pack several postings into one request. After that, the job's time is bounded by rate limits, so the developer looks up the current limits before deciding how far to go.

Packing changes what the model reads, since each posting now arrives beside others. The developer therefore checks quality per item on an eval, comparing the labels from packed requests with those from single-posting requests.